Subcontractors all write into the site notes of a construction-scheduling assistant on the Claude API, and those notes sit in each conversation's opening message. The developer relocates them to a tool result for every thread at once, and older threads begin failing.

Moving untrusted text into a `tool_result` block is a safety fix. In a running conversation it is also an edit: each `thinking` block is checked against the conversation before it, so taking a file or stored memory out of the opening message or out of `system` invalidates all earlier thinking. On 2026-12-16 this was observed on the Claude API as a 400 with `prefix_mismatch_behavior` in `"error"` mode.

New conversations avoid the problem by using the `tool_result` form from the start. A running thread that moves the text must delete all earlier `thinking` and `redacted_thinking` blocks, once, between tool rounds, and record that strip.